**How interface elements are produced in commerce-agents**

When a shopping or merchant agent from the anthropics/commerce-agents repository has interface content to show, that content is delivered as a stream of `ui` events. Validation and filling in both happen on the server side. What gets validated and filled in is a tool call, and the repository's CLAUDE.md names these presentation tool calls, defining UI in those terms as one of its design rules.